The comps-analysis skill in Anthropic's anthropics/financial-services repository has Claude ask four questions before building a comparable company analysis. The first is "Do you have a preferred format or should I adapt the template style?" The second is "Who is the audience?" (investment committee, board presentation, quick reference, detailed memo). The third is "What's the key question?" (valuation, growth analysis, competitive positioning, efficiency). The last is "What's the context?" (M&A evaluation, investment decision, sector benchmarking, performance review).